**Was it the file or the read? (Inference hooks file checks, beta)**

Separating a problem in the upload from a label read that never happened or never finished is possible from the file frame, the request a Claude Enterprise organization's AI security server gets through Inference hooks. If Anthropic didn't read Microsoft Purview labels or didn't complete the read, the reason given is `time_limit`, `failed`, `not_supported`, or `null`, under `sensitivity_labels.type` `not_checked`. If the file could carry a label but blocked the read itself, the reason is `encrypted`, `legacy_binary`, `damaged`, `too_large`, or `null`, and the type is `unreadable`:

```json
{"type": "unreadable", "reason": "damaged"}
```